Filling a Go struct from Claude's structured outputs (responses that follow a JSON schema) begins with `json` tags that repeat the schema's property names, for example `plan_interest`. When the request used a raw schema, the Claude Go SDK delivers the JSON as text among the blocks of `message.Content`, the content returned by `client.Messages.New`. Loop over those blocks and call `json.Unmarshal` on the text of the one that a switch on `block.AsAny().(type)` identifies as `anthropic.TextBlock`.

```go
type ContactInfo struct {
	Name         string `json:"name"`
	PlanInterest string `json:"plan_interest"`
}

var contact ContactInfo
for _, block := range message.Content {
	switch variant := block.AsAny().(type) {
	case anthropic.TextBlock:
		json.Unmarshal([]byte(variant.Text), &contact)
	}
}
```